2,425 Claude Code sessions since December is the count Anthropic gave in August 2026 for Martin Emde, who works on Gusto's AI Dev Tools team. He had seen permission fatigue drag on his colleagues, with work across repositories stalling on folder-access approvals. That work now proceeds without stopping, and jobs such as gathering daily notes from GitHub, Slack and Jira run unattended. The change, which the SMB technology company began as a proactive security upgrade, was adopting auto mode, Claude Code's classifier-based alternative to approving each command.